A QA tester named Rafael has a fresh Unreal build with embedded Zoom meetings and only a few minutes before stand-up. He wants a handful of tests that show whether the basics work.

Three quick probes are listed in the Meeting SDK Unreal preflight runbook, a file in the Zoom plugin of Anthropic's knowledge-work-plugins repository. The runbook is intended for use before deep debugging.

1. Init/auth succeeds before a join or start attempt.
2. The join/start flow completes once on the target platform without stale state.
3. Core media controls (audio, video and share) respond to expected events.

Rafael confirms that SDK initialization and authentication finish first. He then joins or starts one meeting on the platform the build is meant for, watching for leftover state. Last, he exercises audio, video and share and checks that each control responds to the events he expects.